**`confirm` is the only source of approval**

`confirm`, the callable you hand to a driver for the beta computer toolset in the Claude Python and TypeScript SDKs, is where any human approval has to come from. The SDK never prompts anybody itself. A call that `confirm` approves gets run, and when there is no `confirm`, all calls get run, clicks among them. Each computer tool your driver implements also starts out enabled. Omitting `confirm` is a configuration error when the driver implements `type`, `key` or `hold_key` and `configs` hasn't turned them off.